**Questions and Answers on Connecting Planning Center to Claude**

*What does the Planning Center listing offer?*
It is an entry in the Claude marketplace whose tagline reads "Interact with your church data." Connecting Planning Center to Claude lets a user work with ministry data through natural conversation.

*Whose account does the connection use?*
Each user connects with their own Planning Center account.

*How much data can Claude see once connected?*
According to the listing, Claude only sees what the connected user's Planning Center permissions allow. The limit comes from that person's permissions in Planning Center.

*Do any of the listed tools have "create" in their names?*
Two do. The names `people_form_submissions_create` and `people_notes_create` both end in `_create`, and no other tool in the listing carries that suffix.

*Which other tools relate to form submissions?*
The listing has four form tools in all. Alongside `people_form_submissions_create` are `people_form_submissions`, `people_forms` and `people_form_fields`.

*Which tools relate to notes?*
There are three. In addition to `people_notes_create`, Planning Center lists `people_notes` and `people_note_categories` for Claude.

*How do the two `_create` names fit with the rest?*
Each one extends the name of another listed tool. Removing the suffix from `people_form_submissions_create` leaves `people_form_submissions`, and removing it from `people_notes_create` leaves `people_notes`.